Library installs succeed, yet the assistant behind a bicycle repair shop's parts finder keeps coming back with nothing when it looks up supplier pages. The developer has already confirmed that both web tools are switched on for the agent.

In Claude Managed Agents (beta), the next place to look is the environment, the configuration for the agent's sandbox. His Python SDK call passes this:

```python
config={
    "type": "cloud",
    "networking": {"type": "limited", "allow_package_managers": True},
}
```

Under `limited` networking, the `allowed_hosts` list applies to web search and web fetch too, even though those two tools run outside the sandbox. This config lists no hosts, so fetch returns no pages and search returns no results. Allowing package managers lets sandbox code reach public package registries and code hosts, which is why the installs work.

The fix is to add the hosts that the agent needs, such as the suppliers' sites, to `allowed_hosts`.